**Our team lead wants pass/fail numbers written down before we test ticket-routing prompts on the Claude API. Isn't that overkill when we can just look at the results?**

Your lead is right. A Python evaluation function for a `claude-haiku-5-5` ticket classifier can return whether each predicted intent matched the actual intent, plus the token usage from which you calculate cost. Those values are only measurements. A proper evaluation also needs clearly established thresholds and benchmarks that define what a good result is. With thresholds in place, you can tell at scale, and impartially, which routing method is best for you. They also show what changes you might need to make so the classifier better fits your requirements. Set one for accuracy and one for cost per classification.